**Return value of a `chat` helper for tool use (Python SDK)**

A `chat` helper wraps the call to the Claude API in the Anthropic Python SDK. For tool use, it should return the full message object produced by `client.messages.create(**params)` rather than only the text. Returning the whole object preserves all content blocks in the response, including any tool use block in which Claude requests a tool.

```python
message = client.messages.create(**params)
return message
```

In this snippet, `client` is the SDK client and `params` is the dictionary of request parameters.